An error interrupted a coffee roaster's attempt to renew the credentials on Claude's connection to its wholesale-orders server. The main machine seems updated, but nobody is sure about a second host that was added later. Now a security review needs the list of legitimate credentials.

In the Claude Enterprise MCP tunnel check, printed fingerprints can miss something: a proxy can use an old certificate authority (CA) that the print command doesn't show. If a CA replacement failed or isn't finished, or a CA was lost, and a proxy might still serve the old server certificate, the old CA's fingerprint from your records goes on the expected list. Proxies on added hosts count, so the roaster's second host is enough.

An Owner helps with this step. With no recorded fingerprint and a running proxy that might still serve the CA, the Owner revokes no certificate and contacts the Anthropic account team.